**Weekly alerts for leave deadlines**

Open leaves under FMLA, state equivalents (CA CFRA, NY PFL), USERRA, or ADA (Americans with Disabilities Act) leave as accommodation carry hard legal deadlines that keep moving when nobody is looking. An interactive skill acts only when invoked, so Anthropic's Employment Counsel Plugin (`employment-legal`, in anthropics/claude-for-legal) assigns this monitoring to an agent that runs on a schedule and raises decision-point alerts ahead of a missed deadline. Its default cadence is weekly, on Monday, and its name is leave-tracker.